A retired engineer learning statistics as a hobby asked Claude on Claude.ai for a draggable regression plot. What streamed in was nearly right, but it was busier than she wanted, and it had no switch for a concept that she was trying to understand. She considered starting a new chat with a longer, more careful prompt.

She can simply say what to adjust in the same conversation. When an interactive visual that Claude builds in chat is close but missing something, the user says so and Claude redraws it. Typical adjustments are a second variable, a simpler version, or a toggle for a concept that the first pass skipped. She might write that she wants fewer controls and a toggle for the missing concept. This back-and-forth is how she reaches the version that fits what she is trying to get a feel for.